`archive` is the Anthropic Python SDK method that retires a Workload Identity Federation service account or federation issuer. It takes the resource's ID: `svac_...` for a service account (the non-human identity behind federated tokens) and `fdis_...` for an issuer (a registered OIDC provider). The object it returns includes `archived_at`. The client must send an `org:admin` access token.

```python
client = anthropic.Anthropic()

service_account = client.organization.service_accounts.archive(
    "svac_01ABCDEFabcdef0123456789XY"
)
issuer = client.organization.federation.issuers.archive(
    "fdis_01ABCDEFabcdef0123456789XY"
)
```